On Claude Platform on AWS, the `compartment_id` of an `anthropic_workspace` resource (Anthropic Terraform provider) is also the value used to validate a customer-managed encryption key (CMEK). That platform has no separate validation value: the organization's own key is checked against the Workspace's own `compartment_id` when it is attached. If the key policy uses the compartment condition, the value must be added to it before attaching the key. For organizations not on Claude Platform on AWS, the required key configuration in the CMEK integration guide includes a separate value used during key validation.